The `id` field of `BetaEnvironmentDeleteResponse`, the object returned by the Claude API's beta Delete Environment endpoint, is deprecated. It holds the environment identifier, and its value is always identical to that of `environment_id`. Code that handles the deletion confirmation should read `environment_id` instead of `id`.